`/asana-setup` is a command run inside Claude Code that prints the steps for setting up the Asana plugin. The plugin's README calls it the fastest path, and the setup has to be done only once.

```
/asana-setup
```

Users who prefer to work by hand have three stages to complete: creating an Asana OAuth app, adding the Asana V2 MCP server to Claude Code, and then authenticating and verifying the connection.